**Q: Channel removal in Claude Tag returned 400, no `error_code`, and Claude is already off. Why?**

Two cases produce that response in the Claude Tag API (beta, Claude Enterprise only), and neither removes anything:

| Case | What to do |
| --- | --- |
| The channel is a Slack group direct message. | Skip it. |
| The channel has certain settings that an organization owner manages in claude.ai, such as a restricted runner pool. | Ask an organization owner to remove the channel in claude.ai. |

Both cases apply to every organization, whether Claude is on or off, so having Claude off doesn't help here. A group direct message is easy to miss: its Slack ID has the same form as a channel's, and no field marks it. The error message of a rejected change does identify it.